An `ant auth login` profile is one of the credential sources that `AnthropicClient` in the Anthropic C# SDK can read, but only while `ApiKey` has not been assigned. Setting that property to any value, null included, stops the client from reading the profile. Applications that depend on the profile use bare `new()`. Those that inject a key from an environment variable can throw when it is missing, so null is never assigned.

```csharp
AnthropicClient client = new() {
    ApiKey = Environment.GetEnvironmentVariable("MY_API_KEY") ?? throw new Exception("MY_API_KEY is not set")
};
```